**Q: Which skills come with the Pigment plugin for Claude?**

The Pigment plugin's listing in the Claude marketplace shows these among its included skills:

- aggregating-view-data, an execution skill for totals, subtotals and roll-ups other than Sum in a View
- analyzing-pigment-data, for querying, exploring or analyzing existing data in a Pigment workspace
- architecting-multi-application-solutions, a planning skill for decisions such as splitting work across Pigment applications
- auditing-a-pigment-application, an execution skill for auditing, reviewing or health-checking an application
- building-a-full-application, a planning skill for building a complete application from scratch or handling requests that span multiple modeling phases
- building-pigment-frames, for building, updating or troubleshooting a Pigment Frame, which is a full-page, custom-coded visualisation